**Reading a Salesforce picklist in the Small Business plugin**

Getting the list of values for a Salesforce lead's `Status` field takes three steps in Anthropic's Small Business plugin. The skill uses `discover` to find an object-describe operation, calls `describe` on that operation, and runs it with `dispatch_readonly`. Calling `describe` alone won't do it, because that tool covers operations and not objects. According to the plugin's `crm-of-record.md`, no standard Salesforce object or field has a tool of its own. These three tools, along with `dispatch`, are the four tools of Headless 360 that give access to all of them.